On his first week with the investment-banking plugin from Anthropic's anthropics/financial-services repository, a summer associate wonders how to phrase a request so that Claude applies its workflow for estimating a deal's effect on earnings per share. His team uses several names for the same exercise, and he is unsure which ones count.

The relevant piece is the merger-model skill, and its description lists six trigger phrases: "merger model", "accretion dilution", "M&A model", "pro forma EPS", "merger consequences" and "deal impact analysis". A request such as "run an accretion dilution on this acquisition" contains one of them, and so does "prepare the merger consequences page". Any of the six points to the same skill, which builds accretion/dilution analysis for M&A transactions. The plugin also offers a command described as "Accretion/dilution M&A analysis":

```
/merger-model [deal]
```